**What's a "skill" in Managed Agents, and do I have to tell the agent when to use one?**

A skill in Claude Managed Agents (beta) is a reusable, filesystem-based resource that gives an agent domain-specific expertise. It packages workflows, context, and best practices for a field of work, turning a general-purpose agent into a specialist.

You don't have to trigger it. Once a skill is available to the agent, the agent uses it automatically when it is relevant to the task at hand. For instance, the pre-built `xlsx` skill covers Excel work, so an agent that has it can draw on it when a spreadsheet task comes up. Your part is making the skill available, either through the agent's `skills` array or through a GitHub repository mounted on the session.